**Q: If my function misses one of Anthropic's webhook deliveries in the Vercel sandbox quickstart, the next delivery should still pick up that session, right?**

Right. The claude-quickstarts Vercel self-hosted sandbox demo treats the `session.status_run_started` webhook purely as a wake-up signal. The sessions themselves wait in the self-hosted environment's work queue, and each delivery makes the Vercel Function drain everything queued there, not just the session named in the event. A single delivery therefore recovers any deliveries that were missed earlier.

The drain also tolerates bad entries. When the function hits a bad work item, it logs the item and skips it, so one broken item cannot wedge the rest of the queue.